An agent the workflow defines, in a Claude Managed Agents (beta) dynamic workflow run, is assembled from two sources. The workflow supplies its system prompt. The session agent supplies the rest: the model it runs on, plus `tools`, `mcp_servers` and skills. The tools keep their permission policies. Today the defined agent receives all of the session agent's tools, MCP servers and skills, but the API doesn't promise that it gets every one of them.